**Q: I'm new to the Compliance API. When a person on our team sets up a passkey for approving sensitive things in Claude, what shows up in the log?**

The feed records a `step_up_credential_enrolled` activity. In the Claude Compliance API, this type means that a user enrolled a passkey for confirming sensitive actions on their account. To list these enrollments, filter the activities endpoint by type:

```
GET /v1/compliance/activities?activity_types[]=step_up_credential_enrolled
```

The field specific to this activity is `credential_id`, a string that identifies the enrolled credential and looks like `"sucr_..."`. Alongside it you get an `actor` and the optional `id`, `created_at`, `organization_id` and `organization_uuid` fields. Removing such a passkey is logged under a different type, `step_up_credential_revoked`.